**Decision Guide: What Goes Where in Section 8 of the FDA Protocol Template**

FDA-Clinical-Protocol-Template.md, an asset of the clinical-trial-protocol skill in the anthropics/healthcare GitHub repository, is a suggested format for NIH-funded Phase 2 and 3 IND/IDE trials. It places information about study procedures in different locations depending on its kind.

*Is it introductory text for Section 8?* Nothing is written directly beneath "Study Assessments and Procedures." Content goes under the subheadings.

*Does the procedure help determine efficacy under the primary and secondary objectives?* Then it is listed and described in Section 8.1, Efficacy Assessments.

*Is it a detailed instruction?* The protocol discusses procedures at a high level, and detail can be left to separate study documents that the template calls a MOP or SOP.

*Is it the timing of procedures at each visit?* Timing is captured in Section 1.3, Schedule of Activities (SoA), and need not be repeated in 8.1.

*Is the procedure sensitive?* Provocative testing and deception are the template's examples, and such procedures need a justification. Approaches that decrease variability, such as centralized laboratory assessments, are also noted in 8.1.

*Does it concern specimens?* For laboratory evaluations and special assays, 8.1 names the tests or assays and the estimated volume and type of specimen for each. With more than one laboratory, it says which one does which tests. Preparation, handling, storage and shipment get a brief explanation, with the detailed discussion in the MOP.

*Does the information come from regular care?* If a medical chart or diagnostic results from regular care are used for screening or trial data, HIPAA (Health Insurance Portability and Accountability Act) rules, other relevant federal or state laws and local institutional requirements should be followed as applicable. Section 8.1 then notes which information comes from review of existing data.